**Reporting partial output from a running tool call**

Suppose a test run takes minutes and you want Claude to see its output along the way. The reference Python async tool loop for the Messages API can't do that unchanged, because its waiting and collecting code notices only completed calls. Two functions need edits. The first is that collector, `take_finished`, which must also pick up new output from calls still in progress. The second is `add_results`, which writes tool results into the conversation's `messages` list.